A product company embeds an agent in its desktop app and wants to limit which plugin catalogs the agent can use. Some customers have IT administrators who already set their own rules, and the developer is unsure whose list wins.

The Claude Agent SDK for TypeScript handles this through host-supplied `managedSettings`. Version 0.3.282 added support there for two keys: `strictKnownMarketplaces`, an allowlist of marketplaces, and `blockedMarketplaces`, a blocklist.

They combine with admin policy differently. The host's allowlist applies only where admin policy sets none, so a customer administrator's allowlist takes precedence over the app's. The host's blocklist adds to the admin's, so both sets of blocked marketplaces are in force. For a marketplace that must be excluded at every customer, the developer should list it in `blockedMarketplaces`, since leaving it off the app's allowlist has no effect where an admin allowlist exists.